Claude Code 1.0.41 refined the hooks feature in three ways. It split Stop hook triggering into two events, Stop and SubagentStop. It enabled an optional timeout configuration for each hook command. It also added `hook_event_name` to the input that hooks receive. A later release of Anthropic's terminal coding tool, version 1.0.48, added a PreCompact hook.